**Q: Contractor or employee: does `/wage-hour-qa` handle that itself?**

Not always. For the question "Can we classify this person as a contractor?", the wage-hour-qa skill in the employment-legal plugin (anthropics/claude-for-legal) tells Claude to route to another skill if the facts are not already clear:

```
/employment-legal:worker-classification
```

The wage-hour-qa skill points to that worker-classification skill for classification tests, and it notes that the applicable test depends on both the jurisdiction and the purpose. Classification tests are also among the topics for which wage-hour-qa tells Claude to verify that the rule is current.